**We only need EFS on one workspace for now. Is setup incomplete if I skip the policy part?**

No, you can leave it out. Setup for Enterprise Frontier Safeguards (EFS), a beta feature of Claude Platform, has five parts: get access, add cloud resources, turn on EFS for a workspace, set a policy for new workspaces, and check your setup. The fourth is optional.

The policy serves an organization that wants its future workspaces to use EFS controls. You select the settings once, for the whole organization, and they apply to workspaces created afterward. With a single workspace to cover, turning on EFS for it directly is enough. If you set a policy later, it applies to new workspaces and leaves the existing ones unchanged.